**If we adopt Zoom GraphQL, can we drop our webhooks?**

No. The GraphQL guidance in the Zoom plugin for Claude, a partner-built plugin in the anthropics/knowledge-work-plugins repository, addresses this directly. Among the pitfalls it reports from forum threads is "Assuming GraphQL replaces webhooks. It does not." The plugin describes Zoom GraphQL as an alternative query surface, relevant when you want to fetch data without calling many REST endpoints. That role does not cover what webhooks do, so an integration that relies on Zoom webhooks should keep them even after some of its queries move to GraphQL.